Porting an approval service from Python to Go, a developer at a freight insurance broker needs the exact shape of the message that tells a paused agent yes or no. Claude Managed Agents (beta) uses the `user.tool_confirmation` event for this. Its `tool_use_id` holds the ID of the tool-use event being answered, and its `result` is either `"allow"` or `"deny"`.

```json
{"type": "user.tool_confirmation", "tool_use_id": "sevt_01def...", "result": "allow"}
```

The ID field's spelling varies by SDK: Go and C# write `ToolUseID`, Java writes `toolUseId`, and PHP writes `toolUseID`. In Go and C#, the verdict field is `Result`.

The event is accepted only for a call whose `evaluated_permission`, the recorded outcome of its permission check, is `ask`. Confirming any other event gets a 400 error from the API, so the Go service filters on that outcome before sending.